A team deploying Claude on AWS, Google Cloud or Microsoft Foundry can receive responses incrementally whichever model it chooses. The supported list covers the Claude API, Amazon Bedrock, Claude Platform on AWS, both the Anthropic managed and Google managed forms of Claude Models on Google Cloud, and Microsoft Foundry. The `bedrock-runtime` endpoint of Amazon Bedrock is included as well, but what it sends is not plain server-sent events. The capability shared across all of them is Messages API message streaming.